Two safeguards shape how Claude is told to handle matter files in Anthropic's claude-for-legal product-legal plugin. Before anything is written, the user is to be shown what changed and asked to confirm. Reading from one matter while working in another is ruled out, with a single exception: the practice-level CLAUDE.md has `Cross-matter context` set to `on`. Both rules come from the `matter-workspace` skill.